**Q: Safety Case for a tenant with their own Cloud Storage bucket. Who replies, how, and can the deadline move?**

The tenant replies. Under Enterprise Frontier Safeguards (EFS) on Claude Platform, when your customer holds the bucket, your company can't respond to a Safety Case for them. Their answer is a response file, and on Google Cloud Storage it goes in the customer's own folders. The response period is 7 days. A customer who needs longer has to tell you, the platform that serves them, before those 7 days end. Anthropic doesn't notify the customer that a case has arrived, so they need alerts for new files in the bucket.